A policy researcher's assistant, built on the TypeScript Agent SDK, summarizes long government web pages. On the longest ones it needs to get past the opening material, and the developer has been downloading pages and slicing them manually.

The built-in `WebFetch` tool fetches content from a URL and processes it with an AI model. `WebFetchInput` requires two strings, `url` and `prompt`. It also has an optional number, `offset`, which is how many characters to skip from the start of the page. Claude sets `offset` when it needs to keep reading a long page.

```json
{
  "url": "https://example.com/consultation",
  "prompt": "Summarize the proposed changes",
  "offset": 50000
}
```

The value counts characters, not lines or pages. `offset` requires Agent SDK v0.3.290 or later, so the developer must be on that release or a newer one.